A crossword-construction tool tells Claude exactly how many tokens it may spend reasoning before it proposes a grid fill. The developer switched the model string to `claude-opus-4-8`, and now every call to the Messages API returns a 400.

The cause is `budget_tokens`, the fixed thinking allowance. That parameter has been removed on Claude Opus 4.7 and later, on Claude Sonnet 5 and later, and on Claude Fable / Mythos 5, 5.1 and 5.2. Any of those models rejects a request that includes it.

Adaptive thinking replaces it, and it takes no token count. In the raw HTTP body, the developer swaps the old `thinking` object for this one:

```json
"thinking": {"type": "adaptive"}
```

Deleting the `thinking` field altogether would also clear the error, but on Claude Opus 4.8 a request without that field does no thinking.